"We never touch old messages, so why is reasoning being rejected?" asks the developer of a podcast research assistant that calls Claude Fable 5.2 through the Claude API. She audited only the function that appends chat turns.

The preserved-thinking check, which confirms that a replayed `thinking` block still matches the conversation that produced it, looks at more than chat turns. It compares three parts of the request: the `system` prompt, the `tools` array and the `messages` array. Her assistant also rebuilds its system prompt with the episode title and adds a transcript-search tool partway through a session, and either change alters what the check compares.

A preserved-thinking migration therefore covers every place in the project that builds one of those three parts, along every code path that touches them between two requests of one conversation. She should list the builders for `system` and `tools` next to the one for `messages`.